# Questions about claims and assertions when updating a federation rule

A federation rule in the Claude API belongs to workload identity federation. It examines the assertion from an external OIDC identity and, when the match conditions pass, mints an OAuth access token. The answers below concern the beta Update Federation Rule endpoint, `POST /v1/organizations/federation_rules/{federation_rule_id}`.

**Which issuers have an extra matching requirement?**
Five well-known shared issuers do: GitHub Actions, GitLab, Buildkite, Terraform Cloud and Google. A rule on any of them must constrain tenant identity.

**What counts as constraining tenant identity?**
Three forms qualify. The rule can match an identity-bearing claim. It can use a subject prefix that pins the tenant, for example `repo:YOUR_ORG/...`. Or it can use a CEL condition that refers to one of those identity claims, for example `claims.repository_owner`.

**Can `attributes` pull named values out of the claims?**
Not yet. The parameter is defined as a map of CEL expressions, `{name: expr}`, that would replace the existing ones, and sending null clears them. Support has not arrived, and the API rejects every non-empty value with 400. CEL in `attributes` is separate from the CEL condition used inside `match`.

**Does the assertion affect how long the minted token lasts?**
Yes. `token_lifetime_seconds` replaces the lifetime of tokens minted by the rule, with a minimum of 60 and a maximum of 86400. The cap on an actual token is `max(60, min(this value, 2 × remaining assertion validity))` seconds. With the parameter at 86400 and an assertion that has 300 seconds left, the cap is 600 seconds. The formula never yields a cap below 60 seconds.